`computer_toolset_20260801` identifies the Computer Use toolset on Claude Platform. Being a toolset, it is composed of member tools. Its setup takes configs, it offers batch actions, and results use `toolset_name`. Those four elements (member tools, configs, batch actions and `toolset_name` on results) are what a developer works with when setting up Computer Use under this identifier.